### `user.tool_confirmation` grants permission only

`user.tool_confirmation` with `"result": "allow"` approves a Claude Managed Agents custom tool call but executes nothing. Custom tools run in the client, so Python code must go on to call the tool and post a `user.custom_tool_result`. Both events refer to the same `event.id` under different keys: `tool_use_id` in the confirmation and `custom_tool_use_id` in the result.

```python
client.beta.sessions.events.send(session.id, events=[
    {"type": "user.tool_confirmation", "tool_use_id": event.id, "result": "allow"},
])
client.beta.sessions.events.send(session.id, events=[
    {"type": "user.custom_tool_result", "custom_tool_use_id": event.id,
     "content": [{"type": "text", "text": call_tool(event.name, event.input)}]},
])
```

`call_tool` is your own function.